**Our nightly job finishes a session and never needs its scratch files again. We run self-hosted Claude Managed Agents on Kubernetes with a retention period set. Can I just let that handle it?**

If those files have to go, archive the session instead. Wait until its turn ends, then archive it. The dispatcher, which manages the sandbox pods, usually deletes that session's `/workspace` volume within about 5 minutes.

The `dispatcher.retentionDays` setting isn't a deadline. It allows the dispatcher to delete a volume once the sandbox has been stopped for that many days, but the dispatcher can keep the volume longer.

Two exceptions apply even to archiving. No volumes are freed while the dispatcher can't reach your server or the server refuses its environment key, and a storage class with reclaim policy `Retain` keeps the disk and its files.